Showing only USD transfers of 50,000 or more in the TRES Finance ledger needs a range with a floor and no ceiling. The link still includes a comma after the number, because the value always contains exactly one comma whether or not both sides are filled:

```
?assetClasses=FIAT&amountBetween=50000,&amountAsset=USD
```

That query string is a worked example in tres-ledger-link, the URL-building skill of the TRES Finance plugin for Claude Code, and the parameter carrying the range is `amountBetween`.